Predicted strong binders per 100 residues is the unit used for the computable immunogenicity result of a de novo binder, where a strong binder means a peptide predicted to bind HLA class II strongly. The density does not stand alone: reference proteins go through an identical scan and their density is shown next to it. Claude follows this reporting convention in the developability checks of Binder Gauntlet, the binder design skill in the anthropics/life-sciences GitHub repository.